Out of four hundred bottles in a wine cellar's inventory, the finished catalogue sometimes describes only half. The Python job treats "the connection closed quietly" as "the agent is done" and exports whatever exists.

With Claude Managed Agents, those are different things. The session's server-sent events (SSE) stream can fail, and it can also end with no error while the agent's turn is still in progress. One `for event in stream:` pass therefore proves nothing. Only a status event marks the end, so the job should record whether it saw one:

```python
def read_once():
    with client.beta.sessions.events.stream(session_id=session.id) as stream:
        for event in stream:
            if event.type == "session.status_terminated":
                return True
            if event.type == "session.status_idle" and event.stop_reason.type != "requires_action":
                return True
    return False
```

After `False` or a failure, the job opens the stream again and repeats until it reads the status that ends the turn. A stream delivers only the events that occur after it opens.